An operations analyst, Lucía, is putting together a dashboard about how her support team uses Zoom Team Chat. She wants reporting data on conversations and has been looking only at paths that begin with `/chat`, without finding it.

The operations she needs belong to the Reports tag of the Zoom Team Chat API, and they sit under `/report/chat`. The Team Chat reference in the partner-built Zoom plugin for Claude lists two, both using `GET`:

```
GET /report/chat/sessions
GET /report/chat/sessions/{sessionId}
```

The first gets chat sessions reports, and its operation ID is `reportChatSessions`. The second adds a `{sessionId}` to the path and gets chat message reports, with operation ID `reportChatMessages`. Lucía appends either path to the base URL `https://api.zoom.us/v2`.